Claude API spans that show up as separate traces in an observability platform reflect the default OpenTelemetry behavior: they stand apart until you connect them to your application's traces. A different symptom, where a request has no API span and no spans beneath it, can come from trace context whose sampled flag was off. Both the nesting and that flag travel in one place on each request, the W3C `traceparent` header.